**Q: I just cloned anthropics/claude-agent-sdk-python to send a patch. Is there any setup I should run before I start committing?**

Yes. Contributors to the Claude Agent SDK for Python run one script from the repository to install the project's git hooks:

```bash
./scripts/initial-setup.sh
```

A git hook is a script that git runs automatically at a certain step. This setup script installs a pre-push hook, which runs lint checks before each `git push`. Those checks match the project's CI workflow, so a lint problem that CI would flag shows up on your own machine before the code leaves it. The step applies to people contributing to the SDK's repository.